Reading a screenshot of an error dialog, calling a tool, and writing the reply as text in Spanish draws on four capabilities: image and text input, tool use, multilingual support, and text output. No particular model has to be picked to get them, because they are shared by all current models in Anthropic's Claude family of large language models, including Claude Haiku 5.5, Claude Sonnet 5.6, Claude Opus 5.6 and Claude Fable 5.2.